The `me` keyword in the Zoom REST API behaves differently depending on the type of app making the call. According to the Zoom plugin's `build-zoom-rest-api-app` skill in `anthropics/knowledge-work-plugins`, a User OAuth app must use `me`, while a Server-to-Server (S2S) OAuth app must not use it. The skill ties one symptom to this rule: an "Invalid token" error when passing a userId points to a User OAuth app that should be using `me`.